**stub plugin: line, file and tag tools**

The stub accounting plugin in the Claude marketplace lists, among its other tools, these four:

```
add_document_line
add_journal_line
attach_file
clear_entity_tags
```

Two of them are named for adding a line, one to a document and one to a journal. The third name refers to attaching a file, and the fourth to clearing an entity's tags. `attach_file` is the only tool in stub's listing that starts with `attach`, and `clear_entity_tags` is the only one that starts with `clear`.